Version pinning ties each production request on the Claude API to one specific version of an Agent Skill (a directory with `SKILL.md` and any bundled files). Without a pin, meaning `version` is omitted, the request runs whatever version is latest. Any member of the workspace who uploads a new version then changes what production agents run, and the change is immediate. With a pin in place, production stays on the chosen version until the team deliberately promotes another one.